**When did the MCP Tasks and Events Working Group get started? I searched for early mentions under that name and came up empty.**

Its initial charter was dated 2026-03-24, but the group had a different name at that point. It was chartered as the Triggers and Events WG, so that is the name to search for when you look for early material on this Model Context Protocol (MCP) group. The name Tasks and Events WG came later, with a rename on 2026-10-16. The word "triggers" also appears in the name of the group's incubation repository, modelcontextprotocol/experimental-ext-triggers-events.